# Runbook: resuming saved conversations on Claude Fable 5.2

This runbook is for a service that stores Messages API conversations and continues them later on `claude-fable-5-2`. Adaptive thinking is always on for this model, so saved assistant turns can include `thinking` blocks that carry its reasoning.

## When saving

- Store each `thinking` block exactly as received. Blocks that look empty are kept as well, since Claude Fable 5.2 expects all of them back, unchanged, on every turn.
- For a conversation paused in a tool-use loop, keep the blocks so that they can be sent with the tool results.
- Record which account made the request.

## When loading

- Choose credentials for the recorded account or for an account linked to it. If another account sends the conversation, the API drops the Claude Fable 5.2 thinking blocks.
- Add the new turn at the end of `messages` and leave the rest alone. Editing earlier messages, rebuilding `system` or `tools`, or compacting on the client invalidates the thinking blocks that follow the changed content.

## Before release

Because this service assembles the `messages` array itself, test it against `claude-fable-5-2` and resolve each `prefix_binding_mismatch` entry that turns up.

## Diagnosing problems

| Observation | Likely cause | Fix |
|---|---|---|
| 400 error after the history was rewritten | An invalidated thinking block was sent back | Make the history append-only |
| No error after a rewrite, but blocks are dropped | `prefix_mismatch_behavior` is `"drop_block"` | Stop rewriting earlier content |
| Blocks dropped on an unedited history | Replay through an unrelated account | Use the original or a linked account |